The nda-review skill in Anthropic's commercial-legal plugin has specific handling for a unilateral NDA, in which one party discloses and the other only receives. Claude is told not to flag RED (stop and talk to legal) or exit immediately, because a one-way NDA is appropriate in some situations. If the team's playbook doesn't address one-way NDAs for the context, Claude is to run the skill's one-way questionnaire and surface the result for a human.